**Before I write any app code, I'd love a one-off terminal command to see which memory stores exist. I have my Anthropic API key in an environment variable. What do I run?**

Call the Claude API's beta List Memory Stores endpoint, `GET /v1/memory_stores`, with curl:

```bash
curl https://api.anthropic.com/v1/memory_stores \
    -H 'anthropic-version: 2026-10-21' \
    -H 'anthropic-beta: agent-memory-2026-07-22' \
    -H "Authorization: Bearer $ANTHROPIC_API_KEY"
```

The command reads your key from `ANTHROPIC_API_KEY` and sends it as a bearer token in the `Authorization` header. The other two headers name the API version, `2026-10-21`, and the beta, `agent-memory-2026-07-22`. With no query parameters you receive the first page: up to 20 stores, newest first, with archived stores excluded.